Rotating the client secret of a Zoom app can be done with a call to the Zoom Marketplace API. The method is POST, and the path places the app's ID before the action name: `/marketplace/apps/{appId}/rotate_client_secret`. In the Marketplace reference that comes with the Zoom plugin for Claude, which mirrors Zoom's official API Hub OpenAPI document, this endpoint has the summary "Rotate client secret" and the operation ID `RotateClientSecret`.